Scripts that skip the SDK can still suspend, resume or permanently stop a Claude Managed Agents scheduled deployment, the beta object that fires agent sessions on a cron schedule. Each action is a `POST` to the deployment's path with the operation name appended, sent with the header `anthropic-beta: managed-agents-2026-04-01`. Suspending maps to `pause`, resuming to `unpause`, and the irreversible stop to `archive`, after which the deployment cannot be modified:

```
POST /v1/deployments/{deployment_id}/pause
POST /v1/deployments/{deployment_id}/unpause
POST /v1/deployments/{deployment_id}/archive
```